A travel-booking agent loses one hotel chain's credential renewal to a timeout. Renewals for forty other chains are scheduled over the next few minutes, and the on-call engineer doesn't want to lose those too.

With Linked billing in Claude Platform OAuth (beta), a lost network connection, a `5xx` response, or a timeout can mean that `auth.claude.com` has a fault. If one of these made you stop refreshing a customer's tokens, limit the damage:

1. Pause the refreshes of your other customers.
2. Refresh one customer as a test.
3. Resume the rest only after that refresh returns new tokens.

If the test refresh gets `invalid_grant`, try another customer. After any other result, keep the rest paused and handle that failure by its type. For example, wait and resend after a `429`, and don't resend after a read timeout.